A zoo's developer has the animal-feeding-schedule MCP server running behind an MCP tunnel, but she isn't an Owner of the zoo's Claude Enterprise organization and wonders what to ask for and from whom.

Adding the MCP server's connector is a job for an Owner or Primary Owner, so she prepares a handoff note. The zoo chose **Tunnel OAuth configuration**, the connector setting that holds the OAuth URLs. With that setting, the client comes from one of two places: dynamic client registration or the organization's own OAuth client.

Her note also warns about the form's behavior. When the Owner turns the setting on, the form selects **Your own OAuth client**. She states which of the two options the zoo intends to use, and she includes the recorded client ID if it's the zoo's own client.